**Can the Admin API steps for EFS be split up?**

*Was going to attach the bucket in one call and disable Human Review in a later call, with separate buckets for safeguards and transcripts. Fine?*

Change both parts of that plan. To turn on Enterprise Frontier Safeguards (EFS) for an existing workspace, send one Admin API request that attaches the bucket and turns off Anthropic Human Review together. Anthropic can refuse a bucket attachment while Human Review is on.

That request names the same bucket in both storage fields:

| SDK language | Safeguards field | Transcripts field |
| --- | --- | --- |
| Default name | `safeguards_storage` | `transcripts_storage` |
| Java, PHP | `safeguardsStorage` | `transcriptsStorage` |
| C#, Go | `SafeguardsStorage` | `TranscriptsStorage` |